**Q: When Claude suggests an app and I install it, that's a one-time setup and it works in my other chats too?**

Yes. According to Anthropic's April 23, 2026 announcement, once a service is connected to Claude it is available in every conversation, so the connection isn't limited to the chat where you added it. Claude suggests relevant connectors, which are links to outside apps, as you work. Anthropic said that installing a suggested connector takes a click on desktop or a few taps on mobile.